**How the launch-your-agent examples bank separates proven examples from ideas**

launch-your-agent is an Anthropic skill for Claude Code that interviews a technical founder and helps them launch an agent on Claude Managed Agents. Its reference file `examples-bank.md`, collected on 2026-06-14, sorts example agents by whether an official Anthropic source supports them.

The supported group holds seven archetypes, meaning agent patterns that the skill may offer to founders: Data analyst, Ops responder with approval, Document-producing analyst, Engineering agent (issue → PR), Assistant that remembers your users, Recurring compliance / digest scan, and Specialist team. Every entry lists a v0 (the version to build today), the official cookbook or doc behind it, and natural next directions.

A personalization rule limits how far Claude adapts one of these. Claude changes only the name/company/product slots, one sentence of domain context, and the output format. The underlying config shape comes from the cookbook or doc that the archetype traces to.

The unsupported group is a backlog of five ideas that are not yet validated against an official example, and the skill should not offer them in its interview menu:

- Inbox triage would bucket emails and draft replies, and never send them.
- Competitive / market watch would produce a weekly cited digest of competitor changes.
- A support-ticket / review summarizer would cluster by root cause and give the top-3 fixes.
- Research-to-brief would turn one question into a decision-ready brief with sources.
- An investor update drafter would turn monthly metrics and notes into an update draft.

Outside material gets similar treatment. Community walk-throughs, such as Substack or blog tutorials and a third-party onboarding repo, are fine as colour, but Claude always defers to the official docs and cookbooks for API shapes.